**Evidence on your own side that you didn't pay**

An operator testing the Linked billing beta can confirm from its own Console that a request went to the customer's bill. The pattern to look for is a request included in the **Requests** and **Tokens** counts but missing from **Your spend**. Allow time: the figures refresh roughly hourly, and a few hours may pass before a given request appears. They are on the User profiles page, https://platform.claude.com/customers/user-profiles.